**Q: Which `ant` version do I need for Claude Code managed settings through the Admin API? I'm also after workspace rate-limit updates and External Storage.**

The three arrived in separate releases of the Anthropic CLI (`ant`). Workspace rate-limit updates were added to the Admin API coverage first, in 1.43.0 on 2026-10-19. Claude Code managed settings followed in 2.12.0 on 2026-11-19. External Storage came last, in 2.13.0 on 2026-11-23, and it was added to the Admin API beta.

If managed settings are your main goal, 2.12.0 is the minimum. Version 2.13.0 is the first release that comes after all three additions.